A general counsel at a small software firm has blocked out her lunch break to set up a privacy assistant. Partway through, she wonders how much time is left and what the next stretch of questions will be about.

She is running the cold-start-interview skill of the privacy-legal plugin, from Anthropic's claude-for-legal GitHub repository:

```
/privacy-legal:cold-start-interview
```

The stretch ahead is Part 3, titled "House style", and it is budgeted at 1-2 minutes. It covers two kinds of work: how her team handles privacy impact assessments (PIAs) and how it handles data subject access requests (DSARs). The PIA answers feed the `/pia-generation` skill, and the DSAR answers feed `/dsar-response`. Part 3 comes after Part 2, on negotiating positions for data processing agreements, and before Part 4, where she hands over seed documents.